**Questions and answers: Canva AI and its architecture talk**

**What kind of product is Canva AI?**
According to its Code w/ Claude 2026 session description on claude.com, Canva AI is a platform that is both conversational and fully agentic.

**Does it use Claude?**
Yes. The description says that the platform leverages Claude.

**How many people use it?**
The stated figure is tens of millions of users a month.

**Who explains how it is built?**
Danny Wu, whose title is Head of AI Products, presents the architecture behind Canva AI at Code w/ Claude 2026.

**What is the session called?**
The full title is "Inside Canva AI: Architecting an agentic system for tens of millions of users."

**Which tradeoffs does Danny Wu cover?**
The session addresses cost and reliability, specifically the tradeoffs that arise when an agentic platform operates at Canva AI's scale of tens of millions of users each month.

**Is the session limited to the architecture as it stands?**
No. Alongside the architecture behind Canva AI, Wu also covers what the team would do differently if it were starting from scratch and building the platform today.